**I figured a deployment's budget is fixed at creation, and that removing it is permanent. Do I have to recreate my Managed Agents deployment to change it?**

No. Budget updates on a Claude Managed Agents scheduled deployment (beta header `managed-agents-2026-04-01`), the object that launches agent sessions on a cron schedule, follow different rules from a session's. The `budget` field, a spending cap copied onto each fired session, is accepted on both create and update. To clear it, send this in an update:

```json
{"budget": null}
```

Clearing is reversible: a later update can add a budget back, using the usual `{type: "limit", max_list_cost: {amount, currency}}` shape, with `amount` as a string in cents ("500" is $5) and `currency` set to `USD`. Any of these changes takes effect from the next fired session.